**Q: I ran `/claude-api cost-optimize` and expected every fix to be applied, but several came back as suggestions. Did it stop halfway?**

That is intended behavior. In a Claude API cost-optimization pass, a change remains a proposal in two situations. One is that you didn't approve the measurement runs needed to test it. The other is that the change is a tradeoff lever, meaning one that exchanges cost for intelligence (budgets, effort, model choice, multi-model architectures), and it still needs an eval.

Such a proposal comes with its expected savings and its published quality cost, which lets you weigh it before committing. Where you approve the runs and any required eval exists, changes are applied and reported with expected versus measured cost per task.